**I use the beta plugin methods in Ruby. Which type names changed in 2.21.0?**

Anthropic Ruby SDK 2.21.0, released on 2026-12-14, added plugin support outside beta and changed several types for beta callers.

The errors and details types for these six cases lost their Beta prefix and moved out of the beta namespace: `plugin_name_taken`, `registration_pending`, `scan_failed`, `scan_pending`, `skill_name_taken` and `unsupported_charset`.

Plugin types that had been nested under each use became shared named types. An installation setting's target also lost its `organization_member` variant. Update references to the old Beta-prefixed and nested names, and drop any handling of that variant.